Field technicians keep a chat open all shift with an elevator-repair assistant that caches a thick service manual. A proposed optimization would guess each question's difficulty and change how hard Claude works accordingly. The Claude model in use doesn't support per-message effort, the method that sets a new level through a `system` message in `messages` and keeps the cache.

That leaves only the top-level `output_config.effort`, which sets token spending for a whole Messages API request. Because it shapes the rendered prompt, changing it between requests can invalidate all or part of the prompt cache, including prefixes cached in earlier turns.

For a long session that relies on prompt caching with such a model, pick one effort level at the start and keep it constant. The team can store the level with the session record and send that same value on every request.